# How to Start a Merger Analysis with `/merger-model`

These steps apply to the Investment Banking plugin in Anthropic's anthropics/financial-services repository on GitHub.

**1. Load the plugin.** The plugin's README gives this installation command:

```bash
claude --plugin-dir /path/to/investment-banking
```

As an alternative, the README says to copy the plugin to your project's `.claude-plugin/` directory.

**2. Identify the two parties.** The acquirer is the company making the purchase, and the target is the company being purchased. The argument hint for `/merger-model` is "[acquirer] acquiring [target]", so the buyer comes first and the company being bought comes last.

**3. Type the command with both names.** For a hypothetical deal in which Company A buys Company B, the input follows the hint like this:

```
/merger-model Company A acquiring Company B
```

When the acquirer and target are supplied, the command instructs Claude to use them.

**4. Or type the command alone.** The names are not required up front:

```
/merger-model
```

For that case the command file says: "Otherwise ask the user for deal details." Claude is therefore directed to ask you about the transaction, and you supply the details in your reply.

**5. Know what has been requested.** In both cases the command gives Claude the same task, which is to load the skill named `merger-model` and build a merger consequences analysis. The two ways of invoking it differ only in how the information about the deal reaches Claude: through the arguments, or through your answers to its request.